**Where are the request and response schemas for creating, deleting, and versioning Agent Skills?** *I found how to use a Skill in a message, but now I need the management side.*

Look in two API references on Claude Platform. The Skill management API reference covers CRUD operations (create, read, update, delete) for Skills. The Skill versions API reference covers version management. Between them they give the complete request and response schemas and all parameters. If your question concerns a Skill as a whole, start with the first, and if it concerns one of that Skill's versions, go to the second. Running a Skill is a different job, handled in the Messages API through the `container` parameter and the code execution tool.